# Where input tokens fall relative to the cache breakpoint

In Claude API prompt caching, a cache breakpoint marks the end of the prompt prefix to be cached. The usage report sorts a request's input tokens by their position relative to that point and by whether they were stored earlier.

Tokens before the breakpoint fall into two groups. Those that were already cached are retrieved and reported as `cache_read_input_tokens`. Those being cached now, as the request creates a new entry, are reported as `cache_creation_input_tokens`.

Tokens after the last breakpoint form the third group. They are not eligible for the cache, and they alone appear in `input_tokens`. The field's name suggests the whole prompt, but with effective caching it is typically much smaller than the total input. Understanding costs and rate limits requires keeping this distinction in mind.

The total is the sum of the groups:

```text
total_input_tokens = cache_read_input_tokens + cache_creation_input_tokens + input_tokens
```

Take a request whose 100,000-token prefix is fully cached and whose user message adds 50 tokens after the breakpoint. It reports 100,000 read, 0 created and 50 in `input_tokens`, for 100,050 tokens processed.

What a request writes comes from its own content, never from the response. Suppose a tool-use loop runs with thinking, so Claude's reasoning arrives in thinking blocks. A request ending in a cache-marked `tool_result` caches the user message, the prior thinking block, the `tool_use` block and the tool result. The thinking and text that Claude produces in answer are not cached by that request.